**The `waitingFor` field in `claude agents --json`**

`waitingFor` is a field in the JSON output of Claude Code's `claude agents` command. It shows what a waiting session is blocked on, for example a permission prompt. Claude Code 2.1.162 began including it on June 3, 2026, and it appears in the output of this command:

```
claude agents --json
```